**Progressive disclosure in skills (skill-creator)**

Progressive disclosure is the three-level loading system for skills described by the skill-creator skill in anthropics/claude-plugins-official. Level one is metadata, meaning the skill's name and description, about 100 words that are always in context. Level two is the body of SKILL.md, the skill's main instruction file, which is in context whenever the skill triggers and is ideally under 500 lines. Level three is bundled resources, which load as needed and are unlimited in size; scripts among them can execute without being loaded. The guide calls these counts approximate and allows going longer if needed.